A subheading every 200-300 words, paragraphs of 2-4 sentences, and bulleted or numbered lists all break a blog post into readable pieces. Each part of the post should put its key information first, use active voice and contain a minimum of one data point, example or quote. Broad audiences get an 8th-grade reading level, and technical readers get a higher one. These blog practices come from `content-creation`, a skill in the marketing plugin of Anthropic's knowledge-work-plugins repository.